**Q: Commands to install the Apollo plugin in Claude Code?**

There are two commands and a restart. First, add the marketplace for the Apollo plugin from inside Claude Code:

```
/plugin marketplace add apolloio/apollo-mcp-plugin
```

Next, install the plugin itself:

```
/plugin install apollo@apollo-plugin-marketplace
```

Finally, restart Claude Code, which ensures that the Apollo MCP server, the component connecting the plugin to Apollo.io, starts correctly. Note that the two names differ: you add `apolloio/apollo-mcp-plugin`, but the install command refers to `apollo-plugin-marketplace`. After installation, run `/mcp` to authenticate with your Apollo account.